**What should `proxy.url` be on Docker Compose?**

*I edited the config of our Claude Enterprise MCP tunnel, and now the tunnel client's `doctor` command fails at `local proxy`. I may have changed the address.*

In `config/tunnel-client.yaml`, `proxy.url` should be exactly `http://mcp-proxy:8080`. Restore that value if you altered it. That check is specific to Docker Compose and comes in addition to the general step for a failed `local proxy` result, which holds on Helm too: read the proxy's logs, take the error you find there, and look it up among the documented proxy errors. Do both, since a correct address doesn't rule out an error in the proxy itself.